**Repeated context across Claude API requests**

Suppose an application asks several questions about one unchanging codebase or long document, sends a system prompt full of detailed instructions, or carries on a conversation over many turns. Each case resends context that the API has seen before. The Claude Cookbook tutorial dated August 14, 2024 singled out exactly these three workloads as ones that benefit especially from storing context once and reading it back on later calls. The Claude API feature for this is prompt caching, controlled through the `cache_control` field on content blocks.